Keeping a long agent session's conversation history within the context window needs no opt-in on Claude Managed Agents, because compaction there is permanently enabled (the feature is in beta). An application that wants to know when the history was compacted can watch for an event: every compaction produces one, and its name is `agent.thread_context_compacted`.